A validation error stopped a restaurant group's developer mid-update. He was adding the existing purchasing agent as a helper to a new operations lead. The purchasing agent already had two helpers of its own, for supplier quotes and stock counts.

Claude Managed Agents (beta) allows one level of delegation in a multiagent session. The rule is enforced, and a deeper structure is not silently flattened. Rostering an agent that itself has `multiagent` set, whether `multiagent_20261001` or the older `coordinator` type, fails the create or update with a validation error.

The fix is a flat roster made of agents without their own `multiagent`. In Python:

```python
multiagent = {
    "type": "multiagent_20261001",
    "subagents": {"type": "enabled",
                  "predefined_agents": [quote_agent.id, stock_agent.id, rota_agent.id]},
}
```

The purchasing agent's instructions about which helper gets which job move into the operations lead's `system` prompt.